A rich dark base and a mystical mid-tone are two of the color roles in a cosmic presentation theme from the theme-factory skill in Anthropic's anthropics/skills GitHub repository. The base role goes to `#2b1e3e`, called Deep Purple, while the mid-tone role goes to `#4a4e8f`, called Cosmic Blue. The theme that pairs them this way is Midnight Galaxy.